Two lines in a wedding seating planner's Go backend are in the order that feels natural: post the couple's request, then start listening for the answer. Any events that the assistant produces between those two steps never reach the listener.

Claude Managed Agents sessions call for the reverse order, known as stream-first. A session's event stream carries only what happens after it opens, so the stream is opened first and the user message is sent second. With the Anthropic Go SDK, where these calls sit under `client.Beta`:

```go
stream := client.Beta.Sessions.Events.StreamEvents(ctx, session.ID, anthropic.BetaSessionEventStreamParams{})
defer stream.Close()

if _, err := client.Beta.Sessions.Events.Send(ctx, session.ID, anthropic.BetaSessionEventSendParams{
    Events: []anthropic.BetaManagedAgentsEventParamsUnion{{
        OfUserMessage: &anthropic.BetaManagedAgentsUserMessageEventParams{
            Content: []anthropic.BetaManagedAgentsUserMessageEventParamsContentUnion{{
                OfText: &anthropic.BetaManagedAgentsTextBlockParam{
                    Text: "Seat the guests at twelve tables",
                },
            }},
        },
    }},
}); err != nil {
    panic(err)
}
```

After the send, a `for stream.Next()` loop reads each event with `stream.Current()`.